A weekly reporting agent at a logistics firm has stopped running, and Tomasz, the on-call engineer, wants to know which kinds of failure Terraform can report for it.

His team manages the agent with the `anthropic_beta_deployment` resource of the Anthropic Terraform provider, a public beta. A deployment binds an agent to what it needs to run autonomously. The read-only attribute `paused_reason.error.error` holds the failed run's error, with one named variant per kind of failure. Those variants include:

- `session_resource_not_found_error`
- `skill_not_found_error`
- `unknown_error`
- `vault_archived_error`
- `vault_not_found_error`
- `workspace_archived_error`

These six are part of a longer set. The provider's reference page lists no nested fields for any of them, so Tomasz has no documented sub-attribute to read inside, for example, `vault_not_found_error`. Because the attribute is read-only, he inspects it rather than setting it in his configuration.